**The `anthropic-version` and `anthropic-workspace-id` headers on Upload File**

`anthropic-version` and `anthropic-workspace-id` are the two headers listed for the Claude API's Upload File endpoint, `POST /v1/files`. Each takes a string, and each is optional. The curl examples for this endpoint set `anthropic-version` to `2026-10-21`. The `anthropic-workspace-id` header appears in the example for Claude Platform on AWS, where its value comes from an environment variable:

```bash
-H 'anthropic-version: 2026-10-21' \
-H "anthropic-workspace-id: $ANTHROPIC_AWS_WORKSPACE_ID"
```